A developer who spends the day in VS Code and does not want to switch to a terminal to work with Claude Code can stay in the editor by using the Claude Code extension for VS Code. A project can be shared between this extension and other surfaces, because local sessions in the extension, the CLI and Desktop all read the same settings, `CLAUDE.md` and `.mcp.json` files.